A developer is building a settings screen for an accounting firm's bookkeeping agent, with a "reveal key" button beside each saved connection. When she fetches a stored credential to fill in the button, the secret value is missing from the response, and she suspects that the save failed.

An absent secret doesn't indicate a failed save. In Claude Managed Agents, vaults store credentials that Anthropic manages, and the secret fields that a developer supplies are write-only. There are five: `token`, `access_token`, `refresh_token`, `client_secret` and `secret_value`. None of them is ever returned in an API response, whether the credential is for an MCP (Model Context Protocol) server or is an environment variable. A reveal button can't be backed by the vault, so her screen should accept secrets as input without expecting to read them back.